# Matching a change in your logs to a date: Claude Platform, October 2026

When behavior shifts without a deployment on your side, compare the first affected day with the dates below.

**From October 6: an agent's web search follows an admin toggle.** Claude Managed Agents sessions began to obey the **Allow web search** setting on the **Capabilities** page of the Claude Console. The release note describing this appeared on October 20, two weeks later.

**From October 14: an agent receives fewer search results.** Sessions began to apply the organization's web search domain restrictions from the same page. A result now needs approval from two places: those restrictions, and the `allowed_domains` or `blocked_domains` list on the agent's `web_search` tool.

**From October 20: an agent cannot fetch a URL that its own list permits.** Admins who kept web fetch on could now set allowed or blocked domains for the organization, and the Managed Agents `web_fetch` tool followed them. Check the redirect target too. If `docs.example.com` passes both lists but redirects to `cdn.example.net`, the second URL must also pass the organization's list and the tool's list.

**From October 22: fast mode is offered on another platform.** Fast mode, the faster-output option, became available for Claude Opus 5.5 on Claude Models on Google Cloud (Anthropic managed), which launched that day.

**From October 28: a 60 MB request fits.** The maximum request size for the Messages API and the Token Counting API grew from 32 MB to 128 MB. That announcement covered the first-party Claude API, so confirm which platform produced the log line before applying the new figure.